A maintainer of a large codebase has changes to make in several areas and doesn't want them done one after another. Once an agent finishes, she also wants to give it review notes without copying them from one window into another.

Warp, the terminal turned agentic development environment, covers both needs, according to Anthropic's Warp case study. Warp can spawn Claude Code as a sub-agent, meaning an agent started to handle part of a larger job, for parallel work across a codebase. For feedback, Warp's code review feature lets users send comments directly to Claude Code in the terminal. The maintainer can have Warp spawn Claude Code for the parallel changes, then write her comments in code review and send them straight to the agent.